Returning customers of an online shoe store keep retyping their size, so the store's backend developer wants the assistant to carry such details from one visit to the next, and to test that it stores the right things.

The `memory-personalization` shopping flow covers this with the tools `save_memory` and `recall_memories`, which work over a `MemoryStore`. In the commerce-builder plugin for Claude Code (anthropics/commerce-agents), the `/add-commerce-flow` command gives four behaviors for the flow's starter eval cases to pin. When a shopper says "remember this", a fact is saved, checked with `calls_tool: save_memory`. A sensitive attribute is not saved unasked. Catalog text never becomes a fact. A question about the shopper's history calls `recall_memories` first. Together the cases test what gets written, what stays out, and whether memory is read before a history answer.